Dmitri is a cloud engineer at a manufacturer that uses Claude Platform on AWS. A colleague sent him a command for checking the organization's limits, but it expects an API key as a bearer token, and Dmitri has AWS credentials in his shell.

On Claude Platform on AWS, the call to `GET /v1/organizations/rate_limits`, which lists the organization's Messages API rate limits, goes to a regional AWS host and is signed with SigV4, the request signing that curl performs with `--aws-sigv4`:

```bash
curl https://aws-external-anthropic.$AWS_REGION.api.aws/v1/organizations/rate_limits \
    -H 'anthropic-version: 2026-10-21' \
    --aws-sigv4 "aws:amz:$AWS_REGION:aws-external-anthropic" \
    --user "$AWS_ACCESS_KEY_ID:$AWS_SECRET_ACCESS_KEY" \
    -H "x-amz-security-token: $AWS_SESSION_TOKEN" \
    -H "anthropic-workspace-id: $ANTHROPIC_AWS_WORKSPACE_ID"
```

The access key ID and secret go in `--user`, the session token goes in the `x-amz-security-token` header, and the workspace ID goes in `anthropic-workspace-id`. The region appears in both the hostname and the signing string.